Screening accounts for four tool names in Dun & Bradstreet's Claude plugin, covering events, matches, subjects and alerts: `RAScreeningEventsTool`, `RAScreeningMatchesTool`, `RAScreeningSubjectsTool` and `RAScreeningAlertsTool`. Two further tools, `RANotificationsTool` and `RADnBAlertsTool`, refer to notifications and D&B alerts. All six are among the 24 tools listed for the plugin, which is named D&B Risk Analytics.